Appointment Booking for GoHighLevel is a MakeBox plugin listed in the Claude marketplace. It shows a user their GoHighLevel week, finds free times, and books, moves or cancels appointments, making those changes only after the user approves. The plugin also confirms tomorrow's visits, lists the customers who were no-shows, and blocks time off in the user's calendars.